A move from department-specific tools toward enterprise-wide infrastructure is how one survey report interpreted organizations' 12-month plans for building AI agents. The plans covered many functions: 56% of respondents intended research and reporting agents, 49% supply chain optimization, 48% product development, 47% financial planning and analysis, 41% regulatory compliance, 39% recruitment and 31% vendor procurement. Both the numbers and the interpretation appear in the 2026 State of AI Agents Report on claude.com.